# How to get Launch Radar to the point where it can be trusted

The Launch Radar managed-agent template, in Anthropic's claude-for-legal repository, triages upcoming product launches for legal attention and produces a radar memo. It does not arrive production-ready. Its README names five things to do before relying on it.

1. **Point it at your tracker.** Edit `mcp_servers` in `agent.yaml` and `subagents/tracker-reader.yaml` to the MCP URL of the tracker you use.
2. **Load your risk calibration.** The `risk-classifier` worker reads it from `../../product-legal/CLAUDE.md`, which `/product-legal:cold-start-interview` populates. With no calibration, the classifier falls back to keyword triggers only, which the README calls noisy.
3. **Set the cadence.** The default is a weekly scan with a 6-week horizon. Cadence belongs in your scheduler (cron, Temporal, Airflow, EventBridge), not inside the agent.
4. **Run an evaluation.**
5. **Have the product counsel check the first few outputs.** They review them against their own read of the same tickets.

Finishing these steps does not remove the lawyer from the process. According to the README, the thing a team especially does not get from Launch Radar is a replacement for the product counsel. The division of work is stated in two sentences: "This agent triages. A lawyer reviews, flags, decides." An item marked "needs review" in the memo is a lead for counsel to follow up and not a verdict on the launch.

The other labels carry the same limit. "FYI" does not mean a launch is fine, and "skip" does not clear it, so the README advises reviewing the full radar and not only the flagged items.